Optional location and mandatory location differ in granularity and in inputs on Anthropic's commercial products, such as Claude for Work and the Anthropic API. Optional location, used for Claude features like web search, is determined from IP address at the city/region level. Mandatory location, used for security and anti-abuse, is inferred from IP address and other signals at the country/region level. Both are coarse-grained.